On a film set, a production assistant runs a small Rust terminal tool that turns a director's rambling messages into call-sheet entries. She wants output she can read at a glance, and the tool's author is unsure how to get JSON out of the reply.

The tool already uses structured outputs, the Claude API feature that holds the response to a JSON schema sent with the request. In the Claude Rust SDK, `response.parse_output()` converts that schema-conforming reply into a `serde_json::Value`, and the `{:#}` format prints it indented:

```rust
let params = MessageCreateParams::builder()
    .model(Model::ClaudeOpus5_6)
    .max_tokens(1024)
    .messages([MessageParam::user(prompt)])
    .output_config(OutputConfig::new().format(format))
    .build();
let response = client.messages().create(params).await?;

let entry: Value = response.parse_output()?;
println!("{entry:#}");
```

Here `prompt` holds the director's message and `format` comes from `JsonOutputFormat::new()` with the call-sheet schema. The `Value` type is imported from `serde_json`.